**Claude Desktop users whose spend has no group in the Claude apps gateway**

A developer who works in Claude Desktop's Code tab has one extra thing to verify when their cost is absent from a group total. The symptom is a set of `spend.metered` events in the Claude apps gateway's audit log with no `billing_group` field and no `billing_group_ignored` field. Beyond the usual checks (`attributionProject` set, Claude Code v2.1.327 or later, repository folder trusted, a sign-in newer than `billing_group_tag`), the admin should confirm that the conditions are met for a gateway policy's `code` settings to apply in the Code tab.